A legal operations manager at a retailer wants to know exactly when a confidentiality agreement is clean enough to skip the lawyers' queue.

The `triage-nda` skill in Anthropic's legal plugin has Claude classify an NDA (non-disclosure agreement) GREEN, for standard approval, only when all ten conditions hold:

- It is mutual, or unilateral in the appropriate direction.
- All standard carveouts (exclusions from confidentiality) are present.
- The term is 1-3 years, with survival of 2-5 years.
- It has no non-solicitation, non-compete or exclusivity provisions.
- Any residuals clause is narrowly scoped, or there is none.
- The governing law jurisdiction is reasonable.
- Remedies are standard, with no liquidated damages.
- Permitted disclosures include employees, contractors and advisors.
- Return and destruction provisions include a legal/compliance retention exception.
- The definition of confidential information is reasonably scoped.

Missing any one condition rules out GREEN.